The event handler in a car-rental app branches on a permission result attached to each call of the app's own tools, such as one that extends a rental. In testing, the handler crashes because that value is missing from every event.

In Claude Managed Agents on Amazon Bedrock (beta), calls to custom tools appear as `agent.custom_tool_use` events. Those events have no `evaluated_permission` field unless at least one custom tool has a `permission_policy` set. The fix is to set a `permission_policy` on at least one of the agent's custom tools.

Names vary by SDK language. Java and PHP use `permissionPolicy` and `evaluatedPermission`, while C# and Go use `PermissionPolicy` and `EvaluatedPermission`.

When changing an existing agent, remember that an update replaces its `tools`. Send everything you want to keep, because leaving out an entry that disables a tool can enable that tool.